A procurement lead asks why a company would build its own alert investigation tool when outside vendors sell them. Anthropic's answer for CLUE, its in-house detection and response platform, is internal context, which it calls the real differentiator. CLUE connects directly to Anthropic's systems via tools, giving Claude institutional knowledge that Anthropic says external security platforms would never be able to access. Three examples show how this works when an alert fires. Claude can check Slack to see whether the team discussed planned maintenance. It can query the data warehouse to understand baseline behavior. It can examine code repositories to understand what a service actually does. Such knowledge, spread across conversations, data and code, is what indicates whether an event is a real threat or noise.